**Q: If my account gets suspended, Claude Code will just say "Login expired", right? I'd like to know whether I can tell the two apart.**

You can tell them apart, because Claude Code reports them differently. When it tries to renew your saved claude.ai login and the renewal fails because the account itself is suspended, it shows the "Your account is on hold" error in place of `Login expired`.

`Login expired · Please run /login` means that the OAuth service rejected the stored refresh token during renewal, and `/login` is the fix for that. "Your account is on hold" points at the suspended account as the reason the renewal failed.